**My Claude Managed Agents job has no use for the web. In PHP, how do I turn off searching and fetching, and set one permission policy as the toolset's default?**

Both settings go on `BetaManagedAgentsAgentToolset20260401Params::with()`, the agent toolset entry in an agent's `tools:` array. `defaultConfig:` sets the toolset's default, and `configs:` lists per-tool settings:

```php
$toolset = BetaManagedAgentsAgentToolset20260401Params::with(
    defaultConfig: BetaManagedAgentsAgentToolsetDefaultConfigParams::with(
        permissionPolicy: BetaManagedAgentsAutoPolicy::with(),
    ),
    configs: [
        BetaManagedAgentsWebFetchToolConfigParams::with(enabled: false),
        BetaManagedAgentsWebSearchToolConfigParams::with(enabled: false),
    ],
);
```

All five classes are imported from `Anthropic\Beta\Agents`, and this form needs Claude PHP SDK 1.0.0 or later. Under the `auto` permission policy, a tool call can pause for your approval, so your event loop must answer it. Set `enabled` to true on `web_fetch` or `web_search` only when the job needs the web.